Some authorization servers do not support Client ID Metadata Documents, and an MCP client may still have to register with them. For such backwards compatibility, or for specific requirements, the Model Context Protocol (MCP) keeps an older option available: Dynamic Client Registration. A developer starting a new implementation should choose Client ID Metadata Documents, because protocol version `2026-07-28` deprecated Dynamic Client Registration.